**Claude Code quits the moment I finish signing in to Claude for Government. Why?**

Check whether Claude Code has been turned on for your organization, because this is exactly how it behaves when it hasn't. In Claude for Government, the **Claude Code** switch sits under Product availability on the **Config** page, and it is off by default. As long as it stays off, the Claude Code command-line tool exits right after the user signs in.

Ask a tenant administrator or an organization owner to turn the switch on, since those are the roles that do it. Claude Code is also in early access in Claude for Government, so if your agency has not requested access yet, that request goes to your Anthropic representative.